# Worked example: removing an External Key on Claude Platform on AWS

An administrator whose organization uses Claude Platform on AWS wants to delete the external key config with the ID `ekey_01AbCdEfGhIjKlMnOpQrStUv`. No workspace references it any longer, which the Delete External Key endpoint requires.

She stores the ID in `EXTERNAL_KEY_ID`. The value becomes `external_key_id`, the only path parameter of the endpoint. That parameter is a string with a length limit of 2048, and this ID is far below the limit.

On this platform, the request goes to a regional host built from `AWS_REGION`. It is signed with AWS SigV4 using her access key ID and secret access key, and it carries a session token and a workspace ID in headers:

```bash
curl https://aws-external-anthropic.$AWS_REGION.api.aws/v1/organizations/external_keys/$EXTERNAL_KEY_ID \
    -X DELETE \
    -H 'anthropic-version: 2026-10-21' \
    --aws-sigv4 "aws:amz:$AWS_REGION:aws-external-anthropic" \
    --user "$AWS_ACCESS_KEY_ID:$AWS_SECRET_ACCESS_KEY" \
    -H "x-amz-security-token: $AWS_SESSION_TOKEN" \
    -H "anthropic-workspace-id: $ANTHROPIC_AWS_WORKSPACE_ID"
```

The call succeeds with HTTP 200, and the body echoes the `ekey_` ID that she sent:

```json
{
  "id": "ekey_01AbCdEfGhIjKlMnOpQrStUv",
  "external_key_id": "ekey_01AbCdEfGhIjKlMnOpQrStUv",
  "type": "external_key_deleted"
}
```

Had the status been 403, one code that she might have found in `error.details.error_code` of the response body is `sandbox_egress_restricted`, which Delete External Key returns with that status.